**When no file or `--settings` value turns Claude Code tips off**

You have written `"spinnerTipsEnabled": false` in your user, project, and local files, and even passed it through `--settings`, but tips keep appearing under the spinner. This is what happens when your organization has set the key to `true` in managed settings, which outrank all four of those levels. Only an administrator can change that value, so send the request there. The `/status` command identifies the managed source in effect.